A hundred Claude Messages API calls might share a style guide and a set of examples, then diverge at the document each one submits. The shared cache can extend only as far as the calls are identical from the beginning, so the marker belongs on the last example and not on the submitted document. Timestamps and other per-request context are handled the same way. In Claude prompt caching, that marker is the `cache_control` breakpoint at the end of the static prefix.